**How to set up Step 4 with the Claude Code Migration Kit's survey build prompt**

These steps are for the person running a migration with `prompts/05-survey-build.md` from Anthropic's Claude Code Migration Kit, a reference repository that is not actively maintained.

1. Decide whether the step applies. When Step 4 has dissolved into Step 3 per the kit's README, the cheap referee already ran in-loop, and you skip this prompt entirely.

2. Confirm that translation is finished. The prompt is for use after the translation queue is empty, so `queue_runner.mjs status` must show the Step 3 queue at zero.

3. Fill in the four placeholders. `[build command]` is the command that builds the project, and `[module]` is your target's module granularity. Take `[fixer model]` and `[reviewer model]` from the Model plan that was signed off at the feasibility gate.

4. Start the build daemon. The prompt prefers `scripts/build_daemon.sh` as the referee, and you launch it a single time:

```
./build_daemon.sh --cmd "[build command]"
```

From then on it reruns the build whenever the tree changes and writes each round to `migration/build-output-rN.txt`. The fixers, which write the patches, read those numbered files and never run the compiler themselves.

5. Read the report. The prompt instructs Claude to stop and show you the error counts round over round. The report closes with an estimated duration for Step 5 (hello world, then smoke), given in both wall-clock minutes and active-attention minutes and based on the rounds that Claude has just timed.